**Why a Claude Tag API client reads the error code before the status**

An HTTP status narrows a failure down, but in the Claude Tag API (beta, for Claude Enterprise organizations) one status can have several causes. The response can then carry `error.details.error_code`. Three statuses show how much that field adds.

**Status `400` spans whole families.** Bundle errors all use it: `bundle_on_call`, `bundle_attachment_not_supported`, `cmek_operation_unsupported` and `cmek_not_ruled_out`. They answer a request that changes a Bundle's instructions, repositories, plugins, credentials or domain entries. Repository errors use `400` too, and they arise only from a request with an added repository entry, meaning one that a current read doesn't show in the same list. A single update to a Bundle's repositories can therefore fail with a code from either family.

**Status `404` isn't always a bad ID in the path.** During Slack channel setup, `slack_channel_set_up_environment_not_found` reports `settings.environment_id: names no environment the organization can use`. The channel was set up and stays that way, with nothing stored. Fix the environment setting, then change the channel's settings or resend the setup request.

**Status `409` keeps one code across several messages.** `slack_channel_set_up_settings_conflict` carries any of these:

```text
the settings changed while this request ran; read them again and retry
the place was removed while this request ran; read it again and retry
the channel changed while this request ran
```

In these messages, "place" means a channel or workspace. A handler that matches the code covers all three wordings with one branch.

When a response has no code, or a code you don't recognize, handle it by its HTTP status.